The advisor tool, in beta, pairs an executor model with an advisor model that gives it advice. A Claude Opus 4.8 executor can use an advisor that answers in plaintext, Claude Opus 4.8 being one example. A Claude Fable 5.2 executor accepts only Claude Fable 5.2 or Claude Mythos 5.2 as its advisor. Both return an encrypted `advisor_redacted_result` block, so the client can't read the advice text, and code that reads it must drop that dependency.